Disk usage alerts led Marcus, a platform administrator at a logistics company, to a directory where a routing agent had been writing notes for months. One file had grown very large, and dozens of others had not been opened since spring.

The agent uses the memory tool (`memory_20250818`) in the Claude API, which lets it keep notes in external storage across sessions. Looking after that storage can be done on the client side, in the application's own code. Three practices apply:

1. Track file sizes so that memory files cannot grow without bound.
2. Consider clearing out memory files that have not been accessed for an extended time.
3. Validate paths against path traversal, meaning a requested path that escapes the memory directory.

For Marcus, the first practice covers the oversized file and the second covers the stale ones. He adds the third to the handler code in the same change.